Leadfeeder states in its Claude marketplace listing that it provides business contact data from its B2B (business-to-business) database, which it says is built from publicly available sources. The company also names its legal basis for processing this personal data: its legitimate interests under Art. 6(1)(f) GDPR in providing and marketing its services to its users and clients. Both statements are Leadfeeder's own account of its data practices.